Importing memories from ChatGPT or another AI assistant for Claude to use happens at account setup on configure.dev, and Claude is not the channel for it. This is how the process works for Configure, the single memory that goes with a user between assistants and that Claude reaches through the Configure Memory plugin listed in the Claude marketplace on claude.com.